**"Work in a folder" and the + button in Cowork**

**Work in a folder** is an option in the chat bar of Cowork, the workspace in Claude. Selecting it gives Cowork access to a folder, such as the one that holds a user's financial files. The **+** button is the alternative, and it adds individual files. To begin a reconciliation:

1. Download Claude Desktop.
2. Start a Cowork session.
3. Select **Work in a folder** in the chat bar, or add files with **+**.